An events company's developer runs a shell loop that pulls venue plans from claude.ai chats. She added curl's `-J` option so each download would keep its proper name, but the saved files don't get those names.

The cause is the header format. File downloads from the Compliance API for Claude Enterprise put every file name in the `filename*` form of `Content-Disposition`. The `--remote-header-name` (`-J`) option normally saves under the `Content-Disposition` name, but it does not read `filename*`. She should name the file herself with `--output`:

```bash
curl --fail-with-body -sS \
  "https://api.anthropic.com/v1/compliance/apps/chats/files/$FILE_ID/content" \
  -H "x-api-key: $ANTHROPIC_COMPLIANCE_ACCESS_KEY" \
  -H "anthropic-version: 2026-10-21" \
  --output "venue_plan.pdf"
```

In the loop, the name can come from the file's `filename` field in the chat messages response or the Get file metadata response, or from decoding `filename*`. Whichever she picks, the name is untrusted until her script has checked it.